The Claude Files API has no edit or rename step: a file keeps its name and content after upload. Changing what a file contains means uploading a new file, which receives its own unique `file_id`, and deleting the old one. In the Anthropic Python SDK, the cleanup half looks like this, with `file_id` pointing at the outdated file:

```python
client.files.delete(file_id)
```

Deleted files cannot be recovered, so confirm which ID you are removing.